**Is the beta header mandatory for listing Plugin shares?**

*My script sends `anthropic-beta: ce-plugins-2026-09-01` on every Plugins API call because I believed it was required. Can I drop it when listing shares?*

You can. On List Plugin Shares in the Claude Plugins API (Claude Enterprise organizations only), `anthropic-beta: ce-plugins-2026-09-01` is accepted but not required, so the script may keep sending it. If you remove it, the request must send the `anthropic-version` header. This request has no beta header and includes the version header:

```bash
curl https://api.anthropic.com/v1/organizations/plugins/$PLUGIN_ID/shares \
    -H 'anthropic-version: 2026-10-21' \
    -H "Authorization: Bearer $ANTHROPIC_API_KEY"
```

Don't leave out both headers at once.